Over two seasons, a community theater's stage-management helper has spread across several scripts. One script picks the model, another holds the instructions about tone, and a third lists what the helper may call. Whenever a volunteer edits one of them, rehearsal notes come out in a different voice.

Claude Managed Agents (in beta) has a single resource for this, called an agent. An agent is a configuration, reusable and versioned, that defines both persona and capabilities. Five things that shape Claude's behavior during a session are bundled in it: the model, the system prompt, the tools, the MCP servers (which provide standardized third-party capabilities) and the skills (which supply domain-specific context). The theater can move its scattered settings into one agent by filling in `model`, `system`, `tools`, `mcp_servers` and `skills`, together with the required `name`. On Amazon Bedrock, parts of agent setup work differently.